**What does the On-Call Kit's weather report routine ask Claude to do, and how often?**

It asks Claude to run the repo's weather skill on a schedule. In the On-Call Kit (anthropics/oncall-kit on GitHub), a skill is a markdown instruction file that tells Claude how to do one job, and a routine is a standing instruction that a human pastes into the channel. The opt-in weather routine in `templates/routines.md` opens like this:

```
@Claude every {{10 min}}, run the weather skill from the repo.
```

The double braces mark a placeholder. Ten minutes is the template's value, and it gets filled in with your team's own interval. The routine settles when and where the work happens, while the skills and `ONCALL.md` decide how.